**Three ways the S&P Global earnings preview compares a company with its peers**

The report template of the earnings-preview-beta skill, in S&P Global's plugin within the anthropics/financial-services repository, sets the subject company (the one being previewed) against competitors in two charts and one table. Each uses a different device to single out the subject.

| View | Form | Subject company | Competitors |
|---|---|---|---|
| Indexed performance | Multi-line chart, rebased to 100 | Solid thick line, `borderWidth: 3` | Dashed lines, `borderWidth: 1.5` with `borderDash` |
| LTM P/E comparison | Horizontal bars, descending by P/E | Navy, #1a1a4e | Light blue, #85c1e9 |
| Competitor comparison | HTML table | Row with `highlight-row` | No `highlight-row` |

The performance chart relies on line weight and dashes, a visual hierarchy meant to make the subject identifiable immediately. The price-to-earnings chart relies on color and order, so that a reader sees at a glance whether the company trades at a premium or a discount to its peers.

The table carries the most fields. Its columns are Ticker | Company | Mkt Cap ($B) | LTM P/E | NTM P/E | YTD % | 1-Yr %. The `highlight-row` class gives the subject's row a light blue background, and returns are colored with `pos` (green, #0d7a3e) or `neg` (red, #c0392b). Flat values in the report use `neutral` (gray, #555).

One other figure is also a table and not a chart: business segment revenue, with columns Segment | Latest Q Rev ($M) | % of Total | y/y Change.

All of these views are among Figures 1-8, which are numbered sequentially and placed on pages 3-5, each with "Source: S&P Capital IQ" beneath it. The Consensus Estimates table on page 2 is left out of the numbering.